Claude Platform on AWS and Claude Models on Google Cloud (Anthropic managed) both support dynamic workflows, as the Claude API does. On each of the three platforms, the feature's status is beta. Dynamic workflows belong to Claude Managed Agents and let an agent write a program that runs many agents and combines their results. The required beta header is `managed-agents-2026-04-01`.